A DevOps lead at a video game studio switches between several AWS accounts each day. He has just downloaded the setup file for the studio's Claude storage bucket into a directory that already holds Terraform for game servers.

Two preparations come before any deploy of this file, which builds customer-owned storage on Amazon S3 for Enterprise Frontier Safeguards (beta), the feature that keeps a workspace's Sealed Safety Data in your own cloud account. Both apply to CloudFormation and to Terraform.

First, he saves the file in an empty folder. This matters with Terraform because it loads every `.tf` file in the folder, so the game server files would be loaded too. Second, he runs this command:

```bash
aws sts get-caller-identity
```

The output must show the AWS account meant for the bucket. Once it does, he runs the commands from the Claude Console's **Connect storage** dialog.